**Q: We already have a tunnel listed in claude.ai from a while back. How do I tell whether it's one of the old preview ones?**

Open that MCP tunnel's page in claude.ai and look for any of three signs. It is a research preview tunnel if the page carries a **Beta** badge, if it shows **Beta token**, or if it lacks a **Connect tokens** section altogether. One sign is enough. Connect tokens are the credentials that a tunnel client uses to connect to a tunnel, and the current Claude Enterprise setup has an Owner create them in that part of the page. If your tunnel turns out to be a research preview one, read the "Upgrading from research preview" guidance before you begin a Docker Compose deployment.